**Why is there an `events:` line above the stream loop?**

*Fairly new to Go. Code I inherited for Claude Managed Agents has `events:` right before `for stream.Next()`. Can I delete it and just write `break`?*

Keep it. `events:` is a label on the loop, and `break events` uses it to leave the entire `for stream.Next()` loop from inside the type switch that sorts the events. A bare `break` in that position would end only the `switch`, and the loop would go on reading. With the Go SDK's beta session stream, the label is what lets idle and terminated events end the loop:

```go
events:
for stream.Next() {
    switch event := stream.Current().AsAny().(type) {
    case anthropic.BetaManagedAgentsSessionStatusIdleEvent:
        if event.StopReason.Type != "requires_action" {
            break events
        }
    case anthropic.BetaManagedAgentsSessionStatusTerminatedEvent:
        break events
    }
}
```

You may rename the label, for example to `tail:`, as long as each `break` uses the same name.